An event planner juggles three conferences at once in Claude Desktop, each in its own project. She used to sort the list on the side of the Claude tab so that each conference's tasks sat together, and now that choice is missing from the menu. Her company provides the app through a third-party (3P) deployment.

The option was Group by > Project. It was removed from the Claude tab's sidebar in 3P deployments as of version 19.9903.0 (2026-12-10), a removal reported with v19.28495.1 (2026-12-15).

Pinning a project is the way to get that view. When a project is pinned, its tasks can be seen together in the Claude tab's sidebar. The planner pins each of her three conference projects, and she finds each event's tasks together there.